Molly Villagra, a product counsel on Anthropic's legal team, created a weekly routine for Claude Tag, the product that brings Claude into chat tools like Slack. Each Friday, the routine instructs Claude Tag to review the week's counsel feedback and propose an update to the shared instructions of the marketing legal review channel. The proposed update goes to Villagra for her approval. Anthropic described the routine in a post dated August 28, 2026.